A file sitting on disk, such as a finished offer letter, cannot simply be uploaded through the DocuSign API, according to the DocuSign routing reference of the job-post-builder skill in Anthropic's knowledge-work-plugins repository. That reference says a document has to come either from a template already stored in the account or from a URL reachable with no credentials, and that those are the only inputs the API will take.